**Claude Tag: "This channel is shared among several Claude workspaces"**

The notice "This channel is shared among several Claude workspaces, so Claude cannot respond here" comes from Claude Tag, the Claude app in Slack. You see it instead of an answer when you mention `@Claude` in a channel shared across workspaces inside a Slack Enterprise Grid and those workspaces are connected to different Claude organizations. The message always means the channel spans more than one workspace.